**I've set `spinnerTipsEnabled` to `false` in every file I can find and even tried `--settings`. The tips are still there on my work machine. What's left?**

Your organization's managed settings are the likely cause. Managed settings are the ones an organization deploys, and they sit at the top of Claude Code's precedence order. If they set `spinnerTipsEnabled` (the key for the tips under the spinner) to `true`, that value overrides your user, project, and local settings as well as the `--settings` flag.

Run `/status` inside Claude Code to see which managed source applies. No edit to your own files will change the result, so ask your administrator to change the managed value.